**Managed Agents: activity after `max_iterations_reached`?**

Got that result, but the session didn't go idle right away. Is it being graded once more?

**Answer:** There is no extra grading. In Claude Managed Agents (beta), the agent revises its work toward an outcome (a target scored by a grader against your rubric) for a limited number of iterations. When a `span.outcome_evaluation_end` event reports `max_iterations_reached`, a single closing acknowledgment turn comes next, and the session transitions to `idle` after it. No additional evaluation runs. The cap is the optional `max_iterations` field on `user.define_outcome`, which defaults to 3 and can be at most 20.